**Slurm jobs in Claude Science**

A Slurm job is what to ask Claude for when a cluster connected to Claude Science with remote control has to handle large work or GPUs. Code normally runs in a sandbox that limits which files and sites it can reach. For several nodes or your own Slurm scripts, you allow Claude to submit the job as you, and that job runs outside the sandbox.